**Steps to clear `credential_host_restricted` on a credential**

`credential_host_restricted` (`400`) on a credential request to the Claude Tag API, a beta for Claude Enterprise organizations only, clears most simply by dropping an unneeded host. For a host you need:

1. List your Bundles and read each one's domain entries.
2. Find a block entry matching the host; entries requiring approval appear as block entries too.
3. Provided lifting the block is safe wherever that Bundle applies, update the entry to name only hosts that must stay blocked, replacing any wildcard that covers yours. Delete the entry if none remain.

Should the API refuse, make the change in claude.ai.